# Sample code, blog posts and API docs for Zoom Scribe compared

The Scribe skill in the Zoom plugin, a partner-built Claude plugin hosted in anthropics/knowledge-work-plugins, includes a Samples Validation reference. It was checked against several Zoom materials, and it gives them different roles.

| Material | Where it lives | Role in the validation | Stated limit |
|---|---|---|---|
| Official sample | zoom/scribe-quickstart on GitHub | Confirms implementation patterns | An app demo, not a complete production reference for job retry policy, durable queues or transcript storage |
| Docs and OpenAPI inventory | `docs/ai-services/` and `api-hub/ai-services/methods/endpoints.json` | Anchor for endpoint and request-shape decisions | None given |
| Blog posts | `introducing-zoom-ai-services` and `voice-insights-modernize-customer-support-with-scribe` | Scenario framing | Not authoritative API surface documentation |

The blog posts contribute a picture of what teams do downstream of Scribe. In the validation's reading, they reinforce five use cases as the highest in value: post-call summaries, ticket enrichment, compliance/audit logging, searchable archives and customer-support QA workflows.

A developer asking whether Scribe fits a ticket enrichment project can use the posts to frame the scenario. Once the question becomes which endpoint to call and how to shape the request, the validation points to the AI Services docs and the API Hub inventory, whatever wording a post happens to use. The quickstart sits between the two: it shows implementation patterns, but it does not settle how retries, durable queues or transcript storage should work in production.